Oliver, a bookkeeper, sees "failed to read file" in his firm's assistant after a vendor adds a new invoice template to its Model Context Protocol (MCP) server. He reports it as a bug, and the firm's developer looks for the right handling.

SEP-2640, the MCP Skills Extension (Final, created 2026-04-23), describes the sequence. The host holds an entry for the skill with a `resources` manifest of its files, and a file added later is unreadable under that entry. The host refreshes the entry by calling `skills/get` with the URI of the skill's `SKILL.md`. The `resources` set has then changed, so any persisted content-bound approval (approval tied to the skill's content) is revoked and must be obtained again. Only under the refreshed entry is the template readable.

Hosts SHOULD present this as a skill that has changed and needs re-approval, not as a read error.